**Q: What name does a tool end up with once it comes from a plugin's MCP server in Claude Code?**

It gets an automatic prefix built from the plugin name and the server name. For tools provided by a Claude Code plugin's Model Context Protocol (MCP) server, the format is:

```
mcp__plugin_<plugin-name>_<server-name>__<tool-name>
```

Double underscores follow `mcp` and precede the tool name, while single underscores join `plugin`, the plugin name and the server name. The mcp-integration skill in Anthropic's plugin-dev toolkit gives an example in which both the plugin and the server are called `asana`, and the full name it shows is `mcp__plugin_asana_asana__asana_create_task`.